# Who speaks first? Input directions in the Claude Agent SDK

Input between a user and an agent on the Claude Agent SDK can be sorted by who starts the exchange.

When Claude starts it, the request arrives at the `canUseTool` callback in the `query()` options. It may be an approval request for a tool, or a clarifying question sent through the `AskUserQuestion` tool. The tool name tells them apart. In the TypeScript SDK the routing looks like this, where `handleAskUserQuestion` is your own function that displays the questions and returns the answers:

```typescript
canUseTool: async (toolName, input) => {
  if (toolName === "AskUserQuestion") {
    return handleAskUserQuestion(input);
  }
  // Example only: approves every other request
  return { behavior: "allow", updatedInput: input };
}
```

The fallback approval is there only to keep the example short. Deny rules, the permission mode and allow rules are checked before the callback, so some calls are settled without reaching it. This callback and `AskUserQuestion` handle most approval and clarification scenarios, and the SDK adds streaming input and custom tools for the rest.

When the user starts the exchange, streaming input applies. A person who notices that Claude lacks a detail can supply it without waiting to be asked, and a chat interface can forward follow-up messages while a long operation is still running.

When the developer starts it, `AskUserQuestion` is the wrong instrument. Claude writes that tool's questions and options, so a question of the developer's own, such as which workspace to open, is asked from application logic.